# Timeline: one shipping request, two schema failures, one hand-off

This illustration follows a request in an app that uses Claude structured outputs on a message thread. The model is later than Claude 5.5, so it can report a response that misses its schema with the stop reason `schema_enforcement_failed`. The app turns customer emails into delivery records, and its schema requires exactly one destination.

**First attempt.** An email asks to split an order between two addresses. The response ends with `schema_enforcement_failed`. Nothing is resent automatically, since the SDK doesn't retry at this stop reason.

**Preparing the resend.** The app's own code takes over. The request is valid, so a second try can succeed. The developers have allowed for one side effect: server tools might have run in the first attempt and can run again.

**Leaving the thread.** The failed response can stay in the thread, so the app starts a new thread without it and sends the request as a new create request. Its stream handler also expects a different ending on threads. Had part of a strict tool call already been streamed, the stream would have closed with an `error` event.

**Second attempt.** The same stop reason comes back. The next step is a comparison: do the prompt and the schema ask for the same keys and values? Here both ask for a single destination under the same key, so they agree.

**Hand-off.** The app stops resending. A split delivery is a case that this schema can't express, and more attempts might not help. The same holds for an email with no address at all, which lacks a required value. The request is logged and passed to a staff member rather than dropped.